`build-agent`, the skill in Anthropic's Small Business plugin that writes new skills for an owner, holds each one to the requirements that every shipped skill meets:

- The name and folder match, in lowercase with hyphens.
- The description is in third person and says both what the skill does and when to trigger it.
- A real fallback exists for when a connector is missing.
- Anything consequential has approval gates.
- The skill never invents a number, and missing data is reported as missing.